**We have a company rule that a person signs off on outgoing messages. Won't Claude just respect that when it runs as an agent on the Claude API?**

Claude doesn't know your approval policy. It also doesn't know your application's security boundary or its UX surface, the interface your users see. Claude emits tool calls, and your harness, the code that receives and handles those calls, deals with them.

That makes the shape of the tool calls decisive, since it determines what the harness can do. A call to a `send_email` tool with typed arguments is easy to hold for sign-off. The same action inside a bash command arrives as an opaque string and is not easy to gate. Design the tools so that the harness can apply your rule.